**My agent paused almost immediately. I gave it a budget of `"50"`, which should be plenty. What did I do wrong?**

You most likely read the amount as dollars. In Claude Managed Agents (beta), the `amount` in a session budget's `max_list_cost` (the spend cap) is a count of US cents, so `"50"` capped your session at 50 cents. By the same rule, `"125"` is $1.25 and `"500"` is $5. A $5 cap is written like this:

```json
"max_list_cost": {"amount": "500", "currency": "USD"}
```

If you meant $50, the value is `"5000"`. Your paused session isn't lost: it is idle, and updating it with a `max_list_cost` strictly greater than what it has consumed at list prices resumes the work that the budget paused.